Over lunch, a product counsel called Nkechi hears about AI guidance that came out some time ago and that her team never reviewed. She wonders whether it is too late to check it with the tools she uses for fresh announcements.

It is not. The reg-gap-analysis skill, in the ai-governance-legal plugin of Anthropic's claude-for-legal repository, is meant both for when an AI regulation moves and for when a team learns about one it missed. The skill compares the rule with the team's current AI governance posture.

Its description lists the phrases that should trigger it: "new reg just dropped", "does [regulation] affect us", "gap analysis for EU AI Act", and "compliance check against [AI law or guidance]". Pasting regulatory text is a trigger too. Nkechi can ask whether the guidance affects her company, naming it, or paste its wording directly.